**Q: Could someone show me the YAML for "two reviewers on everything, but one is fine when our risk classifier says low" in Claude Approvals?**

Assuming your custom classifier lives in the folder `change_risk`, so its name is `repo/change_risk`, put this in your policy file:

```yaml
# .claude/approvals.yml
version: 1
rules:
  - purpose: "Two people. One is enough when the risk is low."
    paths: ["**"]
    verdict: { claude: comments, seats: 2 }
    override:
      - { if: "repo/change_risk = low", verdict: { claude: comments, seats: 1 } }
```

The rule's own verdict requires two people with `seats: 2`. The `override` entry lowers that to one when the classifier answers `low`. The stricter verdict sits on the rule because it applies when a run gives no answer. Claude Approvals is in public beta for Team and Enterprise organizations.